**Q: I want one Claude Code hook to run after both edits and writes, so I listed both tools in an array. It never runs. What did I get wrong?**

The array is the problem. A hook's `matcher`, the field that decides which tool names trigger the hook, has to be a single string in Claude Code. When it is a JSON array, the hook never fires. Join the tool names with `|` inside one string:

```json
"matcher": "Edit|Write"
```

Claude Code reports an array matcher as an invalid setting when you start an interactive session, and `claude doctor` lists it too. The damage can be wider than one hook: if the array sits under `PreToolUse`, `PermissionRequest`, or `PreSkillShellCommand`, none of the other hooks in that file load either.